**Comparison: Three Levels of AI Readiness Across Five Dimensions**

The readiness matrix in Anthropic's Enterprise AI Transformation Guide sorts scores of 1 to 6 into three levels: "Building foundation" covers 1-2, "Growing capability" covers 3-4, and "Transformation ready" covers 5-6. The table shows how five of the matrix's eight dimensions are described at each level.

| Dimension | Building foundation (1-2) | Growing capability (3-4) | Transformation ready (5-6) |
|---|---|---|---|
| Executive commitment | AI viewed as IT project | CEO interested; competing priorities | CEO championing; multi-year commitment |
| Data infrastructure | Legacy systems; limited cloud | Hybrid cloud; basic DevOps | Cloud-native; strong engineering team |
| AI/ML maturity | No AI experience; exploratory | Initial ML models in production | Multiple AI applications deployed |
| Risk & compliance | Reactive; manual controls | Established program; regular audits | Proactive; automated controls |
| Budget & resources | Project-based funding | Annual AI budget established | Multi-year investment secured |

Reading down the first column gives a picture of an organization at the start: it treats AI as an IT project, funds it project by project, runs legacy systems and relies on manual controls. The middle column describes a company with an interested but busy CEO, a yearly AI budget, regular audits, a hybrid cloud and its first machine learning (ML) models in production.

Two rows reach their top level through a longer time horizon. Executive commitment requires a CEO who champions AI with a multi-year commitment, and budget and resources requires a secured multi-year investment. The other three rows top out with cloud-native infrastructure backed by a strong engineering team, several deployed AI applications, and proactive, automated controls.